**Q: I've run vendor audits for years. I assume the "What If the Detective Built This" plugin scrutinizes outside parties and treats my internal dashboards as ground truth?**

No, your internal dashboards get checked too. According to its listing in the Claude marketplace, the plugin checks every party that could cause or hide the problem against a record that the party does not control. The listing spells out the reach of this in a parenthesis: "your own monitors, dashboards and vendors included." So a dashboard of yours that could be hiding the problem is compared with a record outside its control, just as a vendor's report would be. Being in-house does not exempt a monitor or dashboard from the check.